**I want webhook delivery for an MCP event type, but the Inspector's picker won't offer it. Also the Subscribe button now says Unsubscribe. What's going on?**

Both are normal for the subscribe form in the Events tab of the MCP Inspector web client. The delivery-mode picker covers poll, push and webhook, but it is limited to the modes that the selected event type supports. If webhook is missing, that type doesn't support it.

**Subscribe** turns into **Unsubscribe** when the form matches a subscription that is already running. The form also shows the type's input and payload schemas, the headers its requests carry, an argument form and the chosen mode's options. The tab appears only on a modern-era connection to a server declaring `io.modelcontextprotocol/events`.